**Q: We turned off Allow local MCP servers in the Enterprise Admin Console, but one internal tool runs as a local server and people still need it in Claude Code. Can I exempt just that one?**

Yes. The exemption goes in the JSON on the console's **Claude Code** page. Create an `allowedMcpServers` list there and add the local (stdio) MCP server as a `serverCommand` entry with its exact command and arguments:

```json
{ "serverCommand": ["node", "/opt/example/mcp-server.js"] }
```

Check the **Connectors** page first. If **Allowed plugin MCP servers** is filled in, Claude Code ignores the list in your JSON and the local server doesn't start. Your list also replaces any `allowedMcpServers` list in a computer's managed settings. The switch itself requires Claude Code 2.1.335 or later.